A travel planning agent combines two kinds of tools: web search for local events, and a booking lookup function that runs on the developer's own backend. The developer wrote one handler for "Claude stopped early" and now cannot tell whether to run a function or simply let Claude carry on.

The Claude Messages API separates these cases in the `stop_reason` field. When Claude stops to call a client tool, meaning one that the developer's code runs, the value is `tool_use` and never `pause_turn`. The code then runs the booking lookup and returns the result. The value `pause_turn` comes from server tools such as web search, when the API's server-side loop reaches its iteration limit. There the code sends the assistant content back to continue.

Because this agent uses a server tool, its loop needs both branches. Any agent loop with server tools should handle `pause_turn`.